**Q: Zoom OAuth with PKCE: which URL do I redirect to, and with what params?**

Redirect the user to `https://zoom.us/oauth/authorize` with five query parameters: `response_type=code`, `client_id`, `redirect_uri`, `code_challenge` and `code_challenge_method=S256`. Before redirecting, generate the `code_verifier` (a random secret) and the `code_challenge` (its SHA256 hash), and store the verifier for the token exchange. The PKCE guide in the Zoom plugin, part of Anthropic's knowledge-work-plugins repository, shows it this way, where `generatePKCE()` is the guide's helper that returns both values:

```javascript
app.get('/auth', (req, res) => {
  const { code_verifier, code_challenge } = generatePKCE();
  req.session.pkce_verifier = code_verifier;

  const authURL = new URL('https://zoom.us/oauth/authorize');
  authURL.searchParams.set('response_type', 'code');
  authURL.searchParams.set('client_id', process.env.ZOOM_CLIENT_ID);
  authURL.searchParams.set('redirect_uri', process.env.ZOOM_REDIRECT_URL);
  authURL.searchParams.set('code_challenge', code_challenge);
  authURL.searchParams.set('code_challenge_method', 'S256');

  res.redirect(authURL.toString());
});
```